A general counsel back from two weeks of travel wants to know where a supplier dispute stands, who the contact on the other side is, and which sign-offs have piled up in his name. His department keeps all of this in Mitratech TeamConnect.

The Mitratech Legal plugin covers each of those questions. According to its Claude marketplace listing, the plugin lets Claude find and summarize matters, contacts and other TeamConnect records, and list the approval requests waiting on the user. He can ask Claude to find the dispute and summarize it, ask it to find the contact, and then ask for his pending approval requests. Because he signs in with his own TeamConnect account, the answers come only from what his TeamConnect permissions let him see.